Helen runs IT for a city planning department and doesn't want staff juggling another password for Claude. She would like them to use the same agency login they use for everything else.

Claude for Government works that way through single sign-on. Members sign in through the agency's identity provider, the system that authenticates employees, such as Microsoft Entra, Okta or ADFS. The provider must support either SAML 2.0 or OpenID Connect (OIDC).

Setup has two halves. First, Helen registers Claude for Government as an application inside her identity provider. Then, as tenant administrator, she enters the provider's connection details on the Identity and access page. She also needs a verified domain and a tenant administrator with an email address at a verified domain before connecting. After that, sign-ins are redirected to her provider.